Restrictions and bans are the two kinds of enforcement action that Anthropic can open on a Claude Platform user profile, the record that represents one of your end customers. A restriction limits how Anthropic serves the end customer until the restriction ends, and some of their requests might still succeed in the meantime. A ban means that Anthropic has stopped serving the end customer where the ban applies and doesn't plan to serve them there again. Bans have no end date, and the end customer can't clear one.